One helper function stamps the running time onto every message in a library-catalog cleanup agent, always in the same spot. To match the elapsed-time clock format that Anthropic measured with Claude Opus 5.5 on the Claude API, that function needs two branches, because placement depends on the kind of message. The clock is elapsed time in whole seconds, added to the newest `user` message before every request.

On the first request, the clock is a text block of its own that follows the task. When the message carries tool results, the clock is appended to the text of the last tool result, after a blank line:

```text
Found 3 duplicate records for this title.

[elapsed 252s]
```

If a message holds several tool results, the last one is the one that receives the clock. Earlier clocks remain in place so that the cached prefix still matches.